A hand-maintained spreadsheet tells a travel agency's usage script which tools in Cowork sessions belong to which third-party integration. It goes stale whenever someone adds an integration.

The spreadsheet is unnecessary. In Compliance API local session transcripts (Claude Enterprise only), Cowork and Claude Code call every connector (MCP server) tool under its own name, `mcp__<server>__<tool>`, and that string is the `name` of the `tool_use` block. MCP calls and results are normalized into the ordinary `tool_use` and `tool_result` shapes, as are most server tool calls and results, so one parser reads them.

```python
if block["type"] == "tool_use" and block["name"].startswith("mcp__"):
    _, server, tool = block["name"].split("__", 2)
```

This Python check does not carry over to Claude Science, which calls connectors from code inside its `repl` tool and has no blocks named after them.